"Take control" is the option that gives a user control of Claude's cloud browser, a beta browser on Anthropic's servers that is rolling out gradually on Pro, Max, and Ultra plans. During the user's turn, Claude can't use the browser. Claude can still see what the user enters, and it can see any pages that remain open when the browser is handed back.